`items.resource` in the `anthropic_beta_rbac_role_permissions` data source of the public beta Anthropic Terraform provider says what a role's permission applies to. The provider's documentation describes it as a tagged union: `type` names the kind of resource and determines which identifier fields are present. The schema lists five nested read-only attributes under it: `all_connectors`, `connector`, `connector_scope`, `connector_tool` and `organization`.